**Decision guide: which Claude product fits a startup's task, and where credits apply**

Anthropic's Claude Startups page, which presents its program for early-stage founders, names three Claude products for startups. Each answers a different need.

**If the goal is to add Claude models to a product,** the Claude API is the match. Anthropic describes it as a way to add Claude models with a single integration.

**If the goal is to write and ship software,** Claude Code applies. A founder describes what is needed, and Claude Code works across the code to build, debug, and ship it.

**If the goal is to run production agents,** Claude Managed Agents is the product. Startups use it to create their own agents with MCP, code execution, and tool use. Anthropic says a team can go from prototype to deployed agents in days.

Two further questions concern credits.

**Which platform will the startup use?** Claude Startups credits work only with the first-party Claude API through Claude Console. A team that plans to use AWS, Google Cloud, Azure, or another third-party platform cannot apply the credits there.

**Does the startup have a VC?** According to the program page, a startup may be eligible for up to $100K in additional API credits. Those credits are claimed through the startup's VC.